To get diagnostic information about caching from the Claude API, add the `diagnostics` object to the request. This opt-in enables the GA feature called cache diagnostics, with no beta header involved. Code that targets Vertex AI or Amazon Bedrock cannot use it. For Microsoft Foundry and Claude Platform on AWS, support has not been verified either way, which makes a test on that platform the first step before depending on it.